**Building the worker CLI from source, and the alternatives**

Go 1.26.11 or later lets you compile the Claude Managed Agents (beta) worker CLI yourself. The binary lands in `$(go env GOPATH)/bin`, which may need adding to `PATH`:

```bash
go install github.com/anthropics/anthropic-cli/v2/cmd/ant@latest
export PATH="$PATH:$(go env GOPATH)/bin"
ant --version
```

Without Go, Mac users can run `brew install anthropics/tap/ant`, and `curl -fsSL https://platform.claude.com/install/ant.sh | sh` covers Linux, macOS and Windows Subsystem for Linux (WSL). A sign-in made inside WSL is found by code that also runs in WSL, so Windows developers should keep both there. Every route installs the `ant` CLI, and the version command confirms it.